**`ttlMs` is not a polling interval**

`ttlMs`, the millisecond time-to-live on Model Context Protocol (MCP) list and read results, is a freshness hint. SEP-2549 (created 2026-04-09, Final) says clients SHOULD NOT use it as a polling interval that triggers automatic background refetches. The intended pattern is on demand: the client checks freshness when it needs the list and re-fetches only if the cached copy is stale. An implementation that chooses to poll anyway SHOULD apply jitter and backoff. The current MCP specification is authoritative wherever it differs from this finalized proposal.